**I'm new to this. My chatbot puts the current date in the system prompt on each request, and now Claude Fable 5.1 rejects old thinking blocks. What's the workaround?**

Remove the edit. Preserved thinking on the Claude API binds each `thinking` block to the `system` prompt, tools and messages that preceded it, so a system prompt re-rendered with different content no longer matches. Per-request values such as a date, a counter or live state all cause this. It is classed as a tier 1, or accidental, break, because nothing about the product needs earlier content to change. The other cause in this tier is drift from a round trip through an SDK or your own domain-model types, which alters what you resend. The fix there is the same: eliminate the change.